A curriculum designer suspects that machine-written test questions will all be simple memory checks, and she wants evidence that they can target harder thinking too. The measure Pratham used is Bloom's Taxonomy, the educational framework for assessing everything from basic factual recall to complex, higher-order reasoning. According to the Claude case study on Pratham, the Claude-powered Anytime Testing Machine (ATM), Pratham's practice assessment system, achieved 90% accuracy in generating questions aligned to Bloom's Taxonomy. That figure covers question generation only. Grading has its own number: roughly 80% alignment with content experts on rubric-based scoring. When she cites the ATM's results, the 90% belongs to the questions and the 80% to the marking.